# Questions and Answers on What the Bio-Research Plugin Covers

These answers describe the tools and skills named by the `start` skill of the bio-research plugin, published in Anthropic's GitHub repository anthropics/knowledge-work-plugins. MCP servers are the plugin's integrations with data sources and tools.

**Which servers support drug discovery and clinical work?**
The skill's "Drug Discovery & Clinical" group has four. One is a database of bioactive compounds and another is a platform for drug target discovery. ClinicalTrials.gov serves as the clinical trial registry, and a clinical data platform provides clinical trial site ranking and platform help.

**Is there a tool for making figures?**
Yes. The "Visualization & AI" group includes a scientific illustration tool for creating scientific figures and diagrams. The same group holds an AI research platform, described as AI for biology, with histopathology and drug discovery as its named areas.

**Can the plugin run sequencing pipelines?**
The Nextflow Pipelines skill runs nf-core pipelines. The listed types are RNA-seq, WGS/WES and ATAC-seq.

**What handles output from lab instruments?**
That job belongs to the Instrument Data Converter skill, whose target is Allotrope ASM format.

**Does anything help with deciding what to study?**
Scientific Problem Selection is the relevant skill. It is a systematic framework for choosing research problems.

**Do any servers have to be installed separately?**
Two do. The `start` skill tells Claude to mention a genomics platform and a tool database as additional MCP servers. Both are optional, and both require downloading binary files.